Which packages an Anthropic Cloud environment installs is reported per package manager by the Anthropic Terraform provider. Python packages are in `pip`, Node.js packages in `npm`, Go packages in `go`, Ruby packages in `gem`, Rust packages in `cargo` and Ubuntu/Debian packages in `apt`, all as lists of strings. A `type` string, which can only be "packages", accompanies them. The `anthropic_beta_environments` data source groups these under `items.config.cloud.packages`.